Users who set up a Claude Code plugin by hand need to know what goes in `.claude/my-plugin.local.md`. One answer is a ready-made template in the plugin's README, placed under a `## Configuration` heading, with frontmatter fields such as `enabled: true`, `mode: standard` and `max_retries: 3`. The README entry should also say that Claude Code has to be restarted after the file is created or edited. This advice appears under "Template Generation" in the plugin-settings skill of the plugin-dev plugin, in anthropics/claude-plugins-official.